**Q: Since the manifest of my Claude Code plugin sits in `.claude-plugin/`, I figured my commands and skills folders belong in there too. Right?**

No. The manifest belongs there and the component directories do not. Anthropic's plugin-structure skill, part of the plugin-dev plugin, lists this among its critical rules. The `plugin.json` manifest must be inside the `.claude-plugin/` directory. All component directories (commands, agents, skills and hooks) must sit at the plugin root level and must not be nested inside `.claude-plugin/`. For a plugin folder called `plugin-name`, the manifest is at `plugin-name/.claude-plugin/plugin.json`, while the commands go in `plugin-name/commands/` and the skills in `plugin-name/skills/`, beside the `.claude-plugin/` directory.